Server errors, overloaded responses and request timeouts are all retried automatically by Claude Code when they arrive before any of Claude's response has streamed. A second retry point covers server errors and overloaded responses only: the moment after Claude has finished thinking but before it has started any text or tool call. At that point a server error is retried up to two times. Before v2.1.284, Claude Code ended the turn with the error there.